Odette is an IT specialist at a language school, registering a prototype that teachers will open during their video lessons. She wants to know the smallest permission setting she has to select for the app to be configured properly.

For a Zoom App, this is handled with scopes, which are set in the Scopes tab of the app's page in Zoom Marketplace (marketplace.zoom.us). The Debugging Guide in the Zoom plugin for Claude, part of Anthropic's `knowledge-work-plugins` repository on GitHub, names one scope as the minimum required:

```
zoomapp:inmeeting
```

Odette opens her app in Zoom Marketplace, goes to the Scopes tab and adds `zoomapp:inmeeting`. The guide lists this step as part of the Marketplace configuration for local development, together with the URLs and allow lists that are entered on the Feature tab.